**Q: I run our organization's Claude account. How would I even find out if Anthropic changed how it handles our data?**

There are several places to follow. For announcements, keep up with the Help Center release notes and the in-product notifications. For the underlying documents, go to the Anthropic Trust Center and click Subscribe to updates, and check the Privacy Center and the Commercial Terms from time to time. For most Team plans, the Commercial Terms accepted at signup are your agreement with Anthropic. A change in data handling is a reason to revisit your AI use policy right away, ahead of the usual 90-day review that Claude Academy recommends to nonprofit admins.